**Q: I've run marketing analytics for years and want to know what ground Anthropic's Marketing plugin covers on measurement. Is there anything on attribution?**

Attribution modeling is one of five topics in the plugin's `performance-analytics` skill. The full list is key metrics by channel, reporting templates, trend analysis, attribution modeling and optimization frameworks.

The skill is one of five in the Marketing plugin from Anthropic's GitHub repository anthropics/knowledge-work-plugins. The same plugin also has a slash command, `/performance-report`, which builds a marketing performance report with key metrics, trends and optimization recommendations.